An office manager at a small architecture studio has been asked by a colleague whether a plugin he found is from a known maker or from an anonymous one. The plugin is Ampolletta, which its listing in the Claude marketplace says keeps Claude's usage limits always in view. She checks the line on the listing labeled Developer tier, and for Ampolletta it reads Verified. The marketplace explains what that tier means: "Verified plugins come from developers whose identity Anthropic has verified." The same listing names the maker as GLP Labs. She can tell her colleague that Ampolletta comes from GLP Labs and that Anthropic has verified the identity of its developer.